**Support reply: which spend breakdowns a Claude Enterprise organization can get**

> *Our company is a Claude Enterprise organization on a seat-based plan. I want API spend by workspace and the share that is batched. A contractor with an individual account offered to profile a side project the same way.*

Some of this is possible through the Usage and Cost Analytics API and some is not.

Neither breakdown you named is available. A Claude Enterprise organization cannot split results by `workspace_id`, `api_key_id` or `service_tier`. Other organizations find their batch share by adding `service_tier` to the `group_by[]` list on `GET /v1/organizations/analytics/cost`, but that read does not apply to yours.

That restriction does not name `model`, so start there. Call `GET /v1/organizations/analytics/usage` with `group_by[]=model` and omit `time_bucket_width`, and you receive a single row for each model covering the full date range. The endpoint also lists `context_window` as a grouping dimension.

Your plan changes what the numbers mean. On seat-based Claude Enterprise plans, what the `/usage` and `/cost` endpoints show is limited to usage credits, so label any chart built from them accordingly.

Access needs checking as well. The right credential differs with organization type and platform, so confirm which one applies to you before writing queries.

As for the contractor, an individual account comes with no credential for this API. The side project's cost profile has to be estimated from its request-building code.